**Subdomains count on the tool, not automatically on the environment**

Subdomain handling differs between two lists in Claude Managed Agents (beta header `managed-agents-2026-04-01`). On a web tool (`web_search` or `web_fetch`), a listed domain brings its subdomains along. On a cloud environment with `limited` networking, a bare name stands for a single host. That is why `["example.com"]` on the environment leaves the tool entry `docs.example.com` uncovered. Naming the host in full as `["docs.example.com"]` works, and so does the wildcard form `["*.example.com"]`. The environment list with this stricter matching is `allowed_hosts`.